Both List chats and Get chat messages in the Claude Compliance API include a `tags` object that maps each tag's key to its current value:

```json
{"cost_code": "CC-4410"}
```

Users in eligible Claude Enterprise organizations set these tags on chats that aren't in a project, and they can tag local and remote sessions too. The field is never `null`; a chat without tags returns `{}`.